A feature ships next week with an ad saying it is faster than rival products, and the counsel supporting the team must clear both. She is also expected to watch for new agency rules without drowning in minor ones. Anthropic's Product Legal plugin for Claude fits the first job: it runs launch reviews against the company's internal framework, checks marketing claims for substantiation, and answers risk questions from teams across the business. The Regulatory Legal plugin fits the second. It monitors regulatory developments, filters them to the team's materiality threshold (the level at which a change matters enough to raise), compares new rules against the policy library, and tracks gaps and comment deadlines. Both are among Anthropic's 12 practice-area legal plugins.